**Credentials for the Usage and Cost Analytics API**

The Usage and Cost Analytics API on Claude Platform takes an Admin API credential. Two examples of such a credential are an OAuth access token that has the `org:admin` scope and an Admin API key. An app that uses Linked billing in Claude Platform OAuth (beta) needs one of these credentials to read the usage of its customers' user profiles from its back end.